A `UserPromptSubmit` hook in Claude Desktop on 3P can block a prompt. When it does, that turn stops and the user sees the hook's reason. A blocked first message still reaches the organization's inference provider, however. Claude Desktop sends each session's first message in a separate request to generate the session's title, and that request has no tools and doesn't pass through hooks.